A research lab's instrument database issues short-lived tokens, and the script that fetches them usually takes about 70 seconds. The lab's administrator wants the next token fetched in good time during long working sessions.

Two settings control this in Claude Desktop on 3P, both in the `managedMcpServers` entry for that MCP server. The headers helper is the executable set in `headersHelper` that prints HTTP headers as JSON. `headersHelperTtlSec` sets how many seconds its headers are reused before it runs again, and defaults to 300. `headersHelperRefreshBufferSec` sets how many seconds before that TTL expires the helper re-runs mid-session, and defaults to 60. The buffer should be larger than the helper's typical runtime, so the default is too small for a 70-second script:

```json
"headersHelper": "/opt/lab/headers.sh",
"headersHelperTtlSec": 600,
"headersHelperRefreshBufferSec": 120
```

Headers are now reused for 600 seconds, and the helper re-runs 120 seconds before expiry.